Primary owner, organization owner, user: these titles appear in organizations whose members use Claude apps such as claude.ai. They are examples from one category of role, and a member holds exactly one role from that category in the organization. The category is the Claude Enterprise organization role. It is separate from groups, which belong to the parent organization and connect members to custom roles.